**Accumulator helpers by SDK language: keying by event `id`**

The event-delta accumulator helpers in the Claude Managed Agents (beta) SDKs assemble streamed text fragments into a live message preview, and they come in two groups. The Go, Java, Ruby, and C# helpers key the accumulating preview by the event's `id` themselves (`ID` in C# and Go). The Python, TypeScript, and PHP helpers do not. In those three languages the developer keeps a map from event `id` to preview and folds each delta into the matching entry. Both groups handle the content-block `index`.